**When no past review ever raised an issue**

An issue that a legal team has never blocked is not necessarily safe; the team may simply not have run into it yet. To keep that gap visible, Claude is told to mark the item `[UNTESTED — this issue hasn't come up in the seed reviews, calibration is a guess]`, where the seed reviews are the past launch reviews it read during setup. The warning against confusing "we've never blocked this" with "this is fine" comes from the cold-start-interview skill in Anthropic's Product Counsel Plugin (product-legal, claude-for-legal repository).